**`workspace:inference` and `workspace:developer` for tunneled calls**

`workspace:inference` and `workspace:developer` are the two scopes that let a Workload Identity Federation token make a Messages API request to a Model Context Protocol (MCP) server behind an MCP tunnel, a research preview on Claude Platform. Either one is enough. The token also has to be for the workspace in which the tunnel was created. A third scope, `workspace:manage_tunnels`, won't work here: it grants no Messages API access.